**Is the data retention requirement for Claude Opus 5.6 only a concern for people on old models? We're on Claude Sonnet 5.6 through a cloud platform.**

It applies to you. The age of your current model doesn't decide this step; how you access Claude does. You need to meet the Claude Opus 5.6 data retention requirement if either of these is true:

- Your organization has ZDR (zero data retention).
- You call Claude through a cloud platform.

One condition is enough, and you match the second. A team leaving Claude Opus 4.1 and a team leaving Claude Opus 5.5 or Claude Sonnet 5.6 get the same answer, so put this item on your migration plan before moving traffic.